**Picking a Remote Control behavior in Claude Desktop**

Two questions decide the right value: should new Claude Code sessions in Claude Desktop connect to your other devices, and should Desktop offer your folders to those devices for starting new sessions? Yes to both is **Continue and start new sessions**, and no to both is **Off**. Connecting sessions without offering folders is **Only continue existing sessions**. Offering folders while new Desktop sessions stay unconnected is **Only start new sessions**. All four are values of the **Use Remote Control from your phone and other devices** dropdown, under **Settings > Code** or **Settings > Claude Code**.